The Managed Agents: Daily Brief quickstart, a scheduled Slack briefing agent in Anthropic's claude-quickstarts repository, uses two memory stores with different access. The preferences store is read-only, and the state store beside it is read-write. Its run steps are designed to fail well unattended. The agent keeps per-source bookmarks and a ledger against repeats, and when a source could not be read, it reports that source as unreadable rather than as a quiet day.